A home-made parser in a genealogy app's codebase opens the developer's AWS settings, pulls out secrets and hands them to the code that asks Claude for family-history summaries. A new maintainer would like to delete it.

With SigV4 (AWS Signature Version 4 request signing), Claude Platform on AWS relies on AWS credentials configured through a method that the SDK supports. The AWS default credential provider chain includes these environment and file sources:

- The environment variables `AWS_ACCESS_KEY_ID`, `AWS_SECRET_ACCESS_KEY` and `AWS_SESSION_TOKEN`
- The shared credentials file, `~/.aws/credentials`
- The shared config file, `~/.aws/config`, including SSO and `credential_process`

The maintainer keeps the credentials in one of these places, confirms that the SDK in use supports that method, and removes the parser. Running `aws sts get-caller-identity` verifies that the credentials work.